**What Claude has to be told about a tool that your code runs**

Before Claude can call an inventory lookup in your application, the Messages API request has to supply three things. The first is an identifier of 1 to 128 letters, digits, underscores or hyphens (regex `^[a-zA-Z0-9_-]{1,128}$`), which goes in `name`. The second is a thorough plain text account of the tool's purpose, its behavior and the situations that call for it, which goes in `description`. The third is the expected parameters written as JSON Schema, which go in `input_schema`. Together they define a client tool, and the definition belongs in `tools` at the top level of the request.